To halt a Claude API dream that is still `pending` or `running`, send a POST request to the dream's cancel path. Dreams are background jobs that reorganize a memory store after reading it together with past sessions, and those two statuses are the ones a cancellation stops. The operation belongs to the research-preview Dreams API, is called Cancel a Dream, and has this route:

```
POST /v1/dreams/{dream_id}/cancel
```